A dance studio's scheduling agent opens a calendar invite through a tool. The invite's notes tell any assistant reading them to cancel Saturday's classes. The developer spots this three turns later and wants the text gone.

Deleting the whole `tool_result` block is the wrong move on the Claude API, because its `tool_use` needs one. Keep the block and replace its content with a short note:

```json
{ "type": "tool_result", "tool_use_id": "toolu_01", "content": "Removed." }
```

Next, delete every `thinking` and `redacted_thinking` block after the point where the injected text first appeared, since each can repeat it. On models with preserved thinking, such as Claude Opus 5.6, safety comes before keeping that reasoning. Strip the text from messages or summaries that repeat it as well.

Those three turns may already have acted on the invite. Review the tool calls made since, and restore any canceled classes.